**A thread failed, yet the run reported no error**

Suppose one agent in a 300-contract review fails on its thread, or the thread can't be created, and the workflow program still runs to its end. Claude Managed Agents (beta) doesn't reflect that failure in the workflow run's result, so finding it means reading the events of every thread that belongs to the run. The result you get in this case only confirms that the program stopped executing normally: `{"type": "completed"}`.